A graduate student has just asked for a warning about recursive deletions in her thesis analysis project. Now she wants to open the result and read the message it will show, but she doesn't know where on disk it was saved or what it is called.

Rules made by the hookify plugin, from Anthropic's claude-plugins-official repository, are files in the project's `.claude/` directory, named on the pattern `hookify.<name>.local.md`. Her command was:

```bash
/hookify Warn me when I use rm -rf commands
```

Hookify analyzes that request and creates `.claude/hookify.warn-rm.local.md`. Other rules follow the same shape, such as `.claude/hookify.dangerous-rm.local.md` and `.claude/hookify.sensitive-files.local.md`. The `.claude/` directory meant here is the one in the project root, not the plugin's own directory, and that is the first place to check if a rule isn't triggering.